`max_tokens` goes up to 128,000 on Claude Sonnet 5.5. For agentic coding, set it to that maximum and stream the response:

```json
"max_tokens": 128000
```

For any workload, the value has to leave room for the model's thinking as well as the expected reply. Thinking is counted toward the limit whether or not its content is returned to the caller, so a figure chosen for a request without thinking can cut the reply off.